**Passed an old checkpoint file to `axt-verify` with `--from` and got exit `1`. What does it check on that file?**

Two things can fail. With `--from`, the signature on the checkpoint (a signed statement of the Access Transparency transparency log's contents, a beta feature) has to verify under the ECDSA key built into the `axt-verify` release you are running. If it doesn't, the tool exits `1`. Archives signed before a key rotation have separate guidance, so check whether your file is one of those.

The origin also has to be your organization's, `axt.anthropic.com/<your organization UUID>`. A file with another origin fails whether you pass it with `--from` or with `--from-trusted`.